**Work that is long, or hard to check by eye**

Dana maintains scheduling software for a bus depot and needs to rework how it handles shifts that cross midnight. The change will take many turns, and she cannot tell at a glance whether the new logic is right. She has been adding "please double-check" to her prompts and hoping.

In Claude Code, both conditions are reasons to raise the effort level, the setting that tells the model how many resources to spend. Go above the default when a task should take a long time with many turns and double-checking, or when you cannot quickly verify the result yourself and want more self-checking from the model as it works.

Dana should not jump to the top. She opens the slider with `/effort`, moves up one level, reruns the task, and stops climbing once Claude Code starts finishing the things she thinks it should.